The diff view in Claude Code Desktop (the Code tab of the Claude desktop app) shows what Claude changed so that you can check it before committing. It opens when you click the indicator, such as `+12 -1`, that appears after Claude edits files. Inside it you go through the modifications file by file and can leave comments on specific lines. Claude reads those comments and revises its work. The Code tab is available on Pro, Max, Ultra, Team, and Enterprise subscriptions.